**Q: I'm new to all this and keep seeing Lovable's name next to Claude. In their joint webinar with Anthropic, is Lovable telling its own story, or is it just Anthropic talking about them?**

Lovable tells its own story. In the on-demand webinar "Building for production ready use-cases: How Lovable scales with Claude", the company shares its real-world experience of putting Claude into production for its users, and its AI Lead, Alexandre Pesant, is one of the featured speakers. Anthropic's webinar page calls Lovable "a leading app development platform" and says its account includes "measurable improvements in development velocity and code quality." Both of those descriptions are Anthropic's wording from the webinar listing.